Three seconds is how long a stalled request waits before a retry under a Claude Code startup improvement for Team and Enterprise organizations, which also moved the fetch of policy and managed settings earlier. About 40 minutes is the interval, up from 10, at which claude.ai skill syncing looks for changes when no session is being used. Anthropic's changelog places both timings in Claude Code 2.1.293.